**Isn't the Canva connector for Claude just a search tool plus an export button?**

No, it is broader than that. The Canva connector in the Claude marketplace provides 17 tools, and search and export account for only some of them. Going by their names, the tools fall into six areas: finding and reading designs, importing, exporting, folder organization, commenting and design generation. Six tools handle finding and reading, two concern importing from a URL, three concern export, three concern folders, one adds comments and two concern generation. Examples from outside search and export include `import-design-from-url`, `create-folder`, `add-comment-thread-to-design` and `generate-design`.